**Saving hook-cloned repositories and uncommitted edits**

If your Claude Code self-hosted environment (a public beta on Team and Enterprise plans) gets its repositories through a `checkout` lifecycle hook, plan to snapshot them yourself in the `post-session` hook, because the runner's push before release skips them. Edits that were never committed need saving another way too, since they don't survive a resume on a fresh runner. Both gaps remain even on runners started with `--push-outcome-on-release`.